Claude Team plan seats come in two types, standard and premium, and they differ in how much usage they include. According to Anthropic's announcement of January 28, 2026, every Team seat of either type includes more usage than the Claude Pro plan. A premium seat goes further and includes five times the usage of a standard Team seat.